Lost umbrellas, fare disputes, late routes and charter bookings all reach a regional bus operator's inbox. Its developer counts 24 intents, meaning the labels for what a rider wants, and has been pasting sample messages for every one into a single Claude API prompt that is now hard to edit.

The growth is expected: more classes call for more examples, which can make a prompt unwieldy. For 20+ intent categories, an alternative to consider is hierarchical classification with a mixture of classifiers. It takes two steps:

1. Arrange the intents in a taxonomic tree, such as Fares, Service and Lost Property with narrower intents under each.
2. Build classifiers at every level of the tree so that tickets are routed in a cascade.

Multiple classifiers can raise latency, so Anthropic recommends using Haiku, the fastest model, for this setup.